**The compaction summary: state of the in-progress ticket**

The compaction summary, which replaces the history when `compaction_control` triggers on `client.beta.messages.tool_runner` (Anthropic Python SDK 0.74.1 or later), also captured unfinished work in the Claude Cookbook tutorial of November 24, 2025. For the support ticket in progress it listed completed steps, remaining steps and fields still unset, such as "Priority: NOT YET SET" and "Team: NOT YET ASSIGNED". From that state, Claude continued the ticket after the history was cleared and moved on to later tickets. The tutorial used SDK-based compaction; for Opus 4.6, server-side compaction is recommended.